Following a Claude project through its life in the Claude API's compliance feed, `GET /v1/compliance/activities`, takes a handful of type names. A new project is logged as `claude_project_created`. A change to its sharing settings becomes `claude_project_sharing_updated`, and a report about the project becomes `claude_project_reported`. Archiving gives `claude_project_archived`, whereas deletion gives `claude_project_deleted`.